The stop reason `model_context_window_exceeded` appears when Claude's output runs into the context window limit during generation. On Claude 4.5 models and newer, the Claude API accepts a request even if input tokens plus `max_tokens` add up to more than the context window size. Should generation then hit the limit, it ends with `stop_reason: "model_context_window_exceeded"`. Input that exceeds the window on its own is handled differently: it gets a 400 `invalid_request_error` ("prompt is too long") on every model.